**Code review: a shared allowlist for both Amazon Bedrock offerings**

This Python snippet decides when an application may turn on Resumable Messages, the beta feature that lets one assistant turn pause with a resumption token and finish in a later Messages API request.

```python
BEDROCK_RESUMABLE = {
    "Claude Fable 5.1", "Claude Mythos 5.1", "Claude Fable 5", "Claude Mythos 5",
    "Claude Opus 5.5", "Claude Opus 5", "Claude Opus 4.8",
    "Claude Sonnet 5.5", "Claude Sonnet 5", "Claude Haiku 5.5",
}

def can_resume(offering, model_name):
    return model_name in BEDROCK_RESUMABLE
```

**Comment 1.** The ten names are right for the offering called Amazon Bedrock. The function ignores `offering`, though, and Amazon Bedrock (bedrock-runtime) has a different list of eleven models.

**Comment 2.** For bedrock-runtime the shared set is wrong in both directions. It rejects Claude Fable 5.2 and Claude Mythos 5.2, which bedrock-runtime supports and the other offering doesn't list. It also accepts Claude Mythos 5, which appears only under Amazon Bedrock. Derive a second set:

```python
RUNTIME_RESUMABLE = (BEDROCK_RESUMABLE - {"Claude Mythos 5"}) | {
    "Claude Fable 5.2", "Claude Mythos 5.2",
}
```

**Comment 3.** The model name can't settle the question alone. On bedrock-runtime, resumption is offered through InvokeModel and not through Converse, so the check needs to know which operation is being called.

**Comment 4.** Return `False` for AWS GovCloud on either offering, since the beta isn't available there.

**Comment 5.** Leaving out Claude Opus 5.6 and Claude Sonnet 5.6 is correct. Neither Bedrock offering lists them for Resumable Messages.